**`Download too large` when registering a Claude Tag marketplace**

`Download too large` is how the message begins when a repository's archive is over the 512 MiB limit at the moment an admin clicks **Create** to register it as a plugin marketplace for Claude Tag. Above that message, the dialog says the repository can't be used as a plugin marketplace. There are two ways forward: put the plugins in a smaller dedicated repository, or upload the plugin as a zip file.